**Enabled `resumption` and my fallback credit fields went null**

After I switched on `resumption` in my beta Messages API requests, refusals stopped including a `fallback_credit_token`. Regression?

**Answer:** That is the defined behavior. In a refusal, `stop_details.resumption` says whether another model can take over the turn with a token. Whenever it is set, both `fallback_credit_token` (the code that refunds the cache-miss cost on a fallback retry) and `fallback_has_prefill_claim` (the flag for how to redeem that code) are `null`. When the request does not enable `resumption`, the `resumption` field itself is `null`. Read its `type` to see what you have: `"available_on_other_model"` comes with a `token` for another model, which expires 5 minutes after the refusal, and `"unavailable"` means there is no token.